To see how many people use the new unified Claude experience each day, an Enterprise admin with access to analytics opens Apps in the analytics dashboard and selects the Chat and Cowork unified page. Recent activity may be missing at first, because it can need as long as two days to appear. Finding the page in the dashboard doesn't mean the experience is switched on: any organization that can turn it on sees the page, even before doing so.